An agent-platform maintainer worries that a helper agent inherits too much of the main conversation and answers in whatever shape it likes. She asks how one example keeps the helper's view narrow and its output predictable.

In the support-desk example of anthropics/single-agent-loop-kit, the function `run_subagent_as_tool` in `app/subagents.py` does both. It starts the subagent in a fresh context, giving it its own prompt together with `prompts/subagent_response.md`. When the subagent finishes, the function checks what came back against a schema stored at `app/subagent_response.schema.json`. The v1 change introduced this function so that the `diagnostics` subagent could be called through the `diagnose_device` tool and return a structured, checked result.